**Decision Guide: Does This Step Need an Approval Gate?**

An approval gate is a checkpoint where a skill asks the owner's permission before continuing. The `build-agent` skill in Anthropic's Small Business plugin, which writes new skills from an owner's repeated tasks, lists gates on anything consequential among the requirements that every shipped skill in the plugin meets and every new skill must meet. These questions settle each step.

**Does the step send, spend, publish or delete?** If so, it needs a gate.

**Did the owner hesitate at this step?** Hesitation also calls for a gate. When `build-agent` sorts a task into Fixed, Varies and Judgment, the Judgment parts are those where the owner decides, and they become the gates.

**Did the owner correct Claude with a definite statement?** Corrections made during a walk-through usually mark judgment points, but they come in two kinds. "We skip anything under USD 50" is a rule, and rules belong with the Fixed parts, alongside the sequence, sources and output format. "Hmm, depends" signals a gate.

**Is the step neither consequential nor ambiguous?** Then it should run without asking. The skill warns against gating everything, because a skill that asks permission nine times is worse than doing the task by hand.

**Will the skill be shared with the team, and does it send anything?** In that case `build-agent` recommends draft-only. It calls a skill that emails customers a real hazard when it runs for someone who did not build it and does not know its assumptions. Sharing itself happens with approval, after Claude states who gets the skill, what data it can reach and what it can do unattended.

Placement and phrasing of gates are covered in `reference/skill_authoring.md`.